Dead links pile up on a public library's reading-guide website, and the site's maintainer tests them by hand each month. He already works in Claude Code and would like Claude to follow a saved routine: request every link, note the failures and propose edits.

A custom Agent Skill suits this. It is a folder with a `SKILL.md` file and optional scripts, stored in `~/.claude/skills/` for personal use or `.claude/skills/` for the project. In Claude Code, Skills have full network access, the same as any other program on the user's computer, so the script can reach the linked sites.

That access is specific to Claude Code. The same Skill would have no network access on the Claude API. Skills that fetch external URLs also pose particular risk, because fetched content might contain malicious instructions, so he reviews how the script handles responses.